**Q: On my ultrawide monitor, Claude Code's explanations stretch across the whole terminal and are hard to read. Can I narrow just the text without squashing tables?**

Yes. Claude Code 2.1.282 added a setting named `maxProseWidth` for this case. It caps how wide Claude's prose runs when the terminal is wide. The cap applies to prose alone: tables and code blocks keep the full width of the terminal. A long explanation is therefore held to the limit you set, while a wide table or a code listing in the same reply still uses all the available width.